IHME GBD, the Claude connector for the Institute for Health Metrics and Evaluation's Global Burden of Disease (GBD) study, is operated through ordinary conversation. A user asks Claude a question in natural language and then follows up to narrow, broaden or challenge the results. The connector's marketplace listing states that there are "no special commands required."